**Q: What exactly is the "OAuth app"? Is it the software I deploy?**

It's a registration, and your deployed code is something separate. In Claude Platform OAuth (beta), the OAuth app is the registration in your Claude organization, meaning your company's organization account with Anthropic, that identifies your product to `auth.claude.com`. It has a client ID, a name, a logo, a homepage, and redirect URIs.

Your back end refers to that registration by sending its client ID as `client_id` in the body of every `POST` to the pushed authorization request, token, and revocation endpoints. An unknown client ID at the first two of those endpoints produces `invalid_client`.